A developer building an automated review tool on the Claude Agent SDK wants to begin with none of the ready-made helper agents, so that only what he supplies is available.

Setting `CLAUDE_AGENT_SDK_DISABLE_BUILTIN_AGENTS` to `1` disables all built-in Claude Code subagent types, such as Explore and Plan, which gives SDK users a blank slate. It applies only in non-interactive mode, meaning the `-p` flag:

```bash
export CLAUDE_AGENT_SDK_DISABLE_BUILTIN_AGENTS="1"
claude -p "Review the latest changes"
```

One side effect can break existing automation. The variable also removes `general-purpose`, the subagent that Claude Code runs when an Agent tool call omits `subagent_type`. With the built-ins disabled, such a call fails with `subagent_type is required`, so each Agent tool call has to include that parameter.